The device-type setting and assignment filters in a Microsoft Intune app-protection policy can restrict it to Intune-managed devices. For Claude for Intune, the managed version of Claude for iOS on Enterprise plans, neither should be used that way: the policy must apply to unmanaged devices too, even when every phone is company-owned. A copy of Claude for Intune installed from the App Store can count as unmanaged on an enrolled phone. A restricted policy skips that copy, and the employee is signed out right after signing in.